A vendor manager copies only the confidentiality paragraphs out of a long services contract and asks whether they are acceptable. Those paragraphs do not stand alone, and the `/triage-nda` skill in the Legal plugin of Anthropic's knowledge-work-plugins repository has an instruction for this situation. When a non-disclosure agreement (NDA) is part of a larger agreement, such as a confidentiality section in an MSA (master services agreement), the skill tells Claude to note that the broader agreement context may affect the analysis.

The screening checklist looks for the same thing under Agreement Structure, where one item is to confirm that the NDA is a standalone agreement and not a confidentiality section embedded in a larger commercial agreement. The manager should read the triage result knowing that the rest of the contract may change it.